The Zoom Apps architecture guide, part of the zoom-apps-sdk skill in the Zoom plugin of the anthropics/knowledge-work-plugins repository, describes three layers through which a Zoom App can access data. A Zoom App is a web application that runs inside the Zoom client's embedded browser. Its contextual layer consists of SDK APIs, its server-side layer is the Zoom REST API called via the app's backend, and its header layer is the `X-Zoom-App-Context` HTTP header.